**Why would a fallback retry write to the cache when the same conversation was cached a moment ago? Aren't prompt caches shared across Claude models?**

They aren't shared. On Claude Platform, a prompt cache belongs to one model. When a model refuses a request and you retry it on a fallback model, that second model can't use the first one's cache, so the retry writes the conversation to the fallback model's own cache.

Fallback credit addresses that cost. With the credit applied, the part of the conversation that was already cached is billed at the cache read price instead. Server-side fallback and client-side fallback apply the credit for you. If you write the retry yourself, send the token from the refusal with it.